**Comparison: usual and admin sign-ins in the `ant` CLI**

Reach is the main difference between the ways of signing in to `ant`, the command-line tool for Claude Platform. A usual sign-in works in one workspace. An admin sign-in carries the `org:admin` scope and can make changes across the whole organization.

| Sign-in | Reach | Note |
|---|---|---|
| `ant auth login` | One workspace | The usual sign-in |
| `ant auth login --profile admin --admin` | The organization | Adds `org:admin` to the scopes that a sign-in already requests |
| `ant auth login --profile admin --scope "org:admin"` | The organization | The token can't call Claude |

Two prerequisites apply to admin work. The organization commands for the Admin API, such as `ant organization:users list` for listing members, need the latest version of `ant`. Signing in with `org:admin` needs the admin role.

The second row belongs to a four-command sequence, which you run in a shell kept for administration:

```bash
ant profile list          # note the profile with the asterisk
unset ANTHROPIC_API_KEY
ant auth login --profile admin --admin
export ANTHROPIC_AUTH_TOKEN=$(ant auth print-credentials \
  --profile admin --access-token)
```

The third row is a fallback. Use it when the second row fails with `This organization doesn't allow signing in without an API key`: rerun the sequence with `--scope "org:admin"` in place of `--admin`.

One side effect extends beyond the administration shell. The sign-in makes `admin` the active profile, meaning the one used when a command names none, and your other shells use it too. Clients there that follow the active profile, `ant` among them, can run as an admin until you switch back.

Organization webhooks are outside this table, because they require a different way of signing in.